**Which version of the Zoom Apps SDK does the zoom-apps-sdk skill cover?**

It is based on `@zoom/appssdk` v0.16.x, and it gives 0.16.26+ as the latest version. The skill belongs to the partner-built Zoom plugin in the anthropics/knowledge-work-plugins repository on GitHub. `@zoom/appssdk` is the NPM package that provides JavaScript APIs for web apps running in Zoom's embedded browser. For questions about version compatibility or upgrades, the skill points to its migration guide at `troubleshooting/migration.md`, which holds the SDK version migration notes.